`workspace_id`, the setting that routes requests on Claude Platform on AWS (Anthropic-operated access to the Claude API through AWS infrastructure), can cause two different failures. If it is absent, the SDK client throws during construction and sends no request; a missing AWS region fails the same way. If it is present but wrong, the client builds, the request reaches the server, and the response is a 403. A 403 can also mean that the IAM principal lacks a required action, so check both. The `ant` CLI behaves differently: a missing workspace ID doesn't throw there, so confirm the setup with `ant auth status`.